A university IT developer builds a search index over staff conversations with Claude that run in the cloud. Her import always stops at exactly 100 records, all of them recent, although she knows that many more exist.

She is reading only the first page. The Compliance API remote session list for Claude Enterprise, `GET /v1/compliance/apps/sessions/remote`, returns at most `limit` results in each response. The default is 100 and the maximum is 500. The default ordering, `order_by=created_at`, puts the newest sessions first, which explains why only recent ones arrived.

Each response carries a `next_page` token:

```json
"next_page": "page_AAEfMk93cXpYdGxrZXk"
```

She passes that value back as the `page` query parameter on the following request. The import repeats this and stops when `next_page` is `null`.